Three slice types fill much of a Claude API request written with the Anthropic Go SDK. Conversation turns form a `[]anthropic.MessageParam` and go in `Messages`. System prompt text forms a `[]anthropic.TextBlockParam` and goes in `System`. Tool definitions form a `[]anthropic.ToolUnionParam` and go in `Tools`. Beside them sit `Model`, for example `anthropic.ModelClaudeOpus5_6`, and `MaxTokens`, for example `1024`. The struct holding all of these fields is `anthropic.MessageNewParams`.

```go
message, err := client.Messages.New(context.TODO(), anthropic.MessageNewParams{
	Model:     anthropic.ModelClaudeOpus5_6,
	MaxTokens: 1024,
	Messages: []anthropic.MessageParam{
		anthropic.NewUserMessage(anthropic.NewTextBlock("Where is Lisbon?")),
	},
})
```